**Keeping Claude Code spinner tips in a separate file**

*Question:* I'm an admin. Can I point Claude Code at a tips file instead of inlining everything, and push that through server-managed settings?

*Answer:* A file works, but not by that route. In `spinnerTipsOverride`, `tipsFile` takes an absolute or `~/` path to a local JSON file of up to 256 KB, containing either an array of tip entries or an object with a `tips` array. Claude Code reads it once per process, so edits load at the next start. Server-managed settings can't set `tipsFile`: deploy inline `tips` there, or place the path in an on-disk `managed-settings.json`. The field requires v2.1.247 or later, and project and local settings can't supply it.

```json
{
  "spinnerTipsOverride": { "tipsFile": "~/team-tips.json" }
}
```